`"cache_control": {"type": "ephemeral"}` marks a content block for prompt caching on the Claude API. In the Claude Cookbook speculative prompt caching example (May 15, 2025, Python), the large context sits in a `"type": "text"` block inside a user message, and the `cache_control` field is added to that same block. Here `context_text` stands for the string that holds the SQLite source code being analyzed.

```python
initial_message = {
    "role": "user",
    "content": [
        {
            "type": "text",
            "text": context_text,
            "cache_control": {"type": "ephemeral"},
        }
    ],
}
```